One string selects Claude Sonnet 5.6 across most platforms, so a configuration shared between the Claude API, Claude Platform on AWS, Microsoft Foundry and Claude Models on Google Cloud (Anthropic managed or Google managed) needs a single value. Unlike `claude-sonnet-4-20250514`, that value has no date at the end, and there is no second alias to choose from. Amazon Bedrock is the exception, with its own prefixed form. Everywhere else on this list, the fixed identifier is `claude-sonnet-5-6`.